**Q: Reading through the cwc-long-running-agents hooks, it looks like a screenshot of feature A could unlock a results write for feature B. Am I reading that right?**

You are. The verify gate in Anthropic's anthropics/cwc-long-running-agents repository, the Claude Code hook that guards the test results file, tracks evidence at the session level. Any screenshot the agent opens unlocks one write to that file, with no match between the screenshot and a specific test. If you want per-test evidence tracking, the config's README suggests two changes: extend `track-read.sh` so it records which test ID each screenshot belongs to, and have `verify-gate.sh` match on that ID.